Nowhere in the code of a bike-repair shop's estimate writer is there a date or setting that says which revision of Claude's interface it talks to. A new hire, asked to fill in that detail on an architecture sheet, finds only this:

```python
from anthropic import Anthropic

client = Anthropic()
message = client.messages.create(
    max_tokens=1024,
    messages=[{"role": "user", "content": "Draft an estimate for a brake tune-up."}],
    model="claude-opus-5-6",
)
```

The detail she wants is the API version. Every request to the Claude API uses one, including this request. With the Anthropic Python SDK (the `anthropic` package), requests use the API version that was current when the installed SDK's major version was released. The major version is the first number in the package version.

To fill in the sheet, she should check which major version is running; `print(anthropic.__version__)` shows it. Version 2.0.0, for instance, is the first to use `2026-10-21`.